**An error that says sorry and nothing else**

A warehouse supervisor uploads a stock list and sees a sad cartoon with an apology that something went wrong. He has no idea what failed. Later, a new colleague opens an empty inventory screen and doesn't know where to begin.

Anthropic's frontend-design skill, part of the claude-plugins-official repository, tells Claude to treat failure and emptiness as moments for direction, not mood. An error should explain what went wrong and how to fix it, written in the interface's voice rather than a person's. In the skill's words, "Errors don't apologize, and they are never vague about what happened." An empty screen, it adds, is an invitation to act.

For the warehouse, the upload error would name the problem and the fix, and the blank inventory would prompt the colleague toward a first step.